A developer building a recipe-testing agent for a meal-kit company is writing the internal design notes. One line asks whether a run's conversation disappears once the run finishes. He had assumed that it does.

With Claude Managed Agents (beta), it stays. Sessions are stateful resources, and their transcripts persist until you delete them. To remove old recipe runs, his application has to delete those sessions.

The notes can also record the product's eligibility as it currently stands. Managed Agents is not currently eligible for Zero Data Retention (ZDR), with one exception: self-hosted Managed Agents under Legacy ZDR. It is also not currently eligible for HIPAA Business Associate Agreement (BAA) coverage. For the meal-kit agent, the practical step is a routine that deletes sessions the team no longer needs.